**Q: Is there anything in Anthropic's claude-for-legal repo for keeping track of comment windows on proposed rules?**

Yes. The regulatory-legal plugin (Regulatory Counsel) in the claude-for-legal GitHub repository includes a skill named `comments`. It reviews open comment periods on NPRMs (notices of proposed rulemaking), logs decisions about them and tracks their deadlines. It is meant for the point when an NPRM has a comment window open and you need to surface deadlines, decide whether to file, or record the outcome.

Run it with no argument to see open periods, or add the optional `--decide CMT-ID` argument to record a filing, not-filing or waived decision for one tracked item:

```
/regulatory-legal:comments
/regulatory-legal:comments --decide CMT-001
```